**Event forwarding from JavaScript to native in Zoom's Virtual Agent samples**

Passing an event from JavaScript into the native layer of a mobile app is one of four patterns that the Zoom plugin's virtual-agent skill confirmed when it validated Zoom's sample code. The validated repositories were zoom/virtual-assistant-android-sample and zoom/virtual-assistant-iOS-sample, and the Zoom plugin is a partner-built Claude plugin. According to that validation, the event the samples forward to native code is:

```
support_handoff
```